**Q: My agent has to trim earlier messages sometimes. I'd sooner lose a thinking block than have Fable 5.1 fail the whole request. Is that configurable?**

It is, in beta. The setting is `prefix_mismatch_behavior`, documented on September 1, 2026 and enabled by the `thinking-binding-controls-2026-08-01` beta header.

Some background explains what it governs. On Claude Fable 5.1, the Claude API checks that nothing before a replayed thinking block has changed, meaning `system`, `tools`, and earlier messages. Editing earlier messages makes a later block fail that check. `prefix_mismatch_behavior` chooses between two outcomes for failing blocks: the API rejects them or drops them. You want the drop option. The same header reports dropped blocks in the `input_transformations` response field.